Business Metrics is a one-page part of the earnings-analysis skill's report template in Anthropic's anthropics/financial-services repository. It covers whatever metrics the company emphasizes, with customer count, ARPU (average revenue per user), units and store count as examples. The page compares these metrics with expectations and describes trends and outlook. Its Key Operating Metrics table shows four quarters of each metric, the year-over-year change, the firm's estimate and the variance from it.